**Questions from a deal team about diligence deliverables in Claude Cowork**

*Where do the finished documents end up?* That depends on the connectors added. Through iManage, Claude files the document index, the issues list and the diligence summary in the matter workspace. Through Microsoft 365, the deal team receives the index in Excel and the summary in Word.

*Can the summary follow our usual layout?* It can. Put an earlier diligence summary you like into the working folder, and Claude matches its headings and structure.

*How do we decide which entries to check first?* Add the instruction "flag anything you're not confident about" to the diligence prompt. The entries Claude marks are the ones to verify ahead of the rest.

*Is there help with the disclosure schedule?* The Corporate Legal plugin includes `/material-contract-schedule`. It takes the diligence findings and assembles the material contracts disclosure schedule, applying the definition of Material Contract in the purchase agreement and formatting the result as that agreement's schedule format requires.

*How does the plugin gather house and deal background?* Its `/cold-start-interview` skill conducts a house cold-start interview that covers the request list and a prior memo. A per-deal pass then handles the context specific to one deal.

*What if we can't add the plugin?* When an admin manages plugins and Corporate Legal isn't yet available, a plain diligence prompt in Claude Cowork still works.